Getting from a creative brief to finished content can take several steps: generating assets, editing them and refining them. fal's entry in the Claude Marketplace describes an agent that orchestrates such multi-step workflows for teams, who work with it in natural language. That agent is fal Agent, which is powered by Claude and runs on fal's generative media platform.